**Delete Skill Version on Claude Platform on AWS**

Delete Skill Version on Claude Platform on AWS deletes one version of a skill through the regional host `aws-external-anthropic.$AWS_REGION.api.aws`. The request is signed with SigV4 through curl's `--aws-sigv4` option, using the AWS access key pair and session token, and it sends the workspace ID in the `anthropic-workspace-id` header.

```bash
curl https://aws-external-anthropic.$AWS_REGION.api.aws/v1/skills/$SKILL_ID/versions/$VERSION \
    -X DELETE \
    -H 'anthropic-version: 2026-10-21' \
    --aws-sigv4 "aws:amz:$AWS_REGION:aws-external-anthropic" \
    --user "$AWS_ACCESS_KEY_ID:$AWS_SECRET_ACCESS_KEY" \
    -H "x-amz-security-token: $AWS_SESSION_TOKEN" \
    -H "anthropic-workspace-id: $ANTHROPIC_AWS_WORKSPACE_ID"
```